# Parent settings in Claude Code: who can supply them and what gets through

Parent settings are the settings that an application passes to Claude Code when it starts it. Administrators who run a Claude apps gateway, the self-hosted service that sits between Claude Code clients and a model provider, often deploy `parentSettingsBehavior: "merge"` in managed settings so that Claude Desktop can hand policy to its embedded sessions. The opt-in is not specific to Claude Desktop. After it is deployed, every host process that launches Claude Code can supply parent settings, including an Agent SDK application or an IDE extension.

Claude Code runs parent settings through an allowlist of restrictive keys. The filter is not purely restrictive, though, because some of the keys it allows can widen access. Permission allow rules and sandbox allowlists from the host take effect unless the administrator sets the `allowManaged*Only` locks. Deny and ask rules in the administrator's policy hold with or without the locks, since Claude Code evaluates them ahead of any allow rule.

There are five locks:

- `allowManagedPermissionRulesOnly`
- `allowManagedMcpServersOnly`
- `allowManagedHooksOnly`
- `sandbox.network.allowManagedDomainsOnly`
- `sandbox.filesystem.allowManagedReadPathsOnly`

Each works on its own, so turning on one leaves the areas of the other four unrestricted. To bring parent settings as near to restriction-only as the filter supports, an administrator sets all five, together with the allowlists they govern, in the same places that carry the merge opt-in.

Some keys get through even then. One is `strictPluginOnlyCustomization`, which no lock blocks. A host that passes it makes Claude Code ignore the developer's own customization, and that includes any protective hooks the developer has set up.